Undocumented systems, and code that nobody can read anymore because the people who wrote it are retired, are typical of the last-minute projects that PwC partner Ussama Baggili described to Anthropic. His examples were AS400, enterprise resource planning (ERP) systems for supply chain, and healthcare third-party administrator (TPA) systems. Provided that the client grants access to its code, he said, the client quickly receives a deliverable-worthy point of view and ends up with documentation. The analysis is run with Claude Code by PwC's legacy and mainframe modernization practice.